**The Data Analyst plugin: an overview**

Anthropic's GitHub repository anthropics/knowledge-work-plugins contains a plugin named `data`, titled the Data Analyst plugin. A plugin in this repository is a bundle of components, such as skills and slash commands, assembled for one job function. The Data Analyst plugin is designed primarily for Cowork, Anthropic's agentic desktop application, though it also works in Claude Code.

Its scope covers SQL queries, data exploration, visualization, dashboards and insight generation. According to its README, it works with any data warehouse, any SQL dialect and any analytics stack. The stated purpose is to turn Claude into a data analyst collaborator, one that helps the user explore datasets, write optimized SQL, build visualizations, create interactive dashboards and validate analyses before they are shared with stakeholders.

The plugin has two kinds of components, with six of each. Slash commands are typed by the user to start a piece of work. The six commands are:

- `/analyze`
- `/explore-data`
- `/write-query`
- `/create-viz`
- `/build-dashboard`
- `/validate`

Skills each cover one area of analytical practice, such as SQL or statistics. The six skills are:

- `sql-queries`
- `data-exploration`
- `data-visualization`
- `statistical-analysis`
- `data-validation`
- `interactive-dashboard-builder`

The two lists are easy to tell apart by their form. Every command name begins with a slash, and no skill name does. Some names are close, such as the command `/explore-data` and the skill `data-exploration`, or the command `/validate` and the skill `data-validation`.